**I inherited a runbook for cutting our Claude app's cost with an eval, and the last line just says "joint confirm." What do I do with its result?**

The joint confirm is the final eval check on the configuration that the search selected, and its outcome determines how the search closes. It has gates, the thresholds that the configuration has to meet. If the confirm passes its gates, ship the configuration. If it fails them, write an honest report of the best gated configuration, meaning the best one that did pass its gates. Those are the two endings. A failed confirm is not a cue to start searching again on the confirm's data.